**Q: I'm writing an MCP client in Ruby and want to check the tool names a server sends me. Can I reject names based on my own rules?**

You can validate tool names, but the reference for that check is the format that the Model Context Protocol (MCP) specifies. The best practices in the Ruby "Build an MCP client" tutorial make two points. Tool names can be validated according to MCP's specified format, and a tool name that conforms to that format should not fail validation by an MCP client.

In practice, your own rules shouldn't be stricter in a way that turns away conforming names. If a server offers a tool whose name fits the MCP format, your client's validation should let it pass.